An app developer has a trained detector that works well on his workstation, but the product has to ship on several kinds of hardware, and each runtime expects a different file format.

The `yolo-export` skill in the Ultralytics YOLO plugin for Claude handles exporting and deploying Ultralytics YOLO models, in Ultralytics Platform or in code. In the Platform web UI it covers the Export tab. For code, it covers a command-line form and a Python method:

```
yolo export
```

```python
model.export()
```

The target formats named for the skill include ONNX, TensorRT, CoreML, Core AI, OpenVINO, LiteRT and NCNN. He can match each device he supports against that list, then export from the Platform tab or from his own scripts.